# Why self-hosted runners in one environment must agree on paths

A Claude Code self-hosted environment, in public beta on Team and Enterprise plans, runs cloud sessions on runner processes that an operator deploys inside their own network. A session is not bound to one runner for life. When a runner dies in the middle of a session, the server puts the session back in the queue and a different runner in the environment takes it.

The new runner works out where the repository goes from two of its own flags. `--base-dir` names the base directory, which normally defaults to `/workspace`. `--capacity` selects the layout. At `--capacity 1`, the checkout sits directly under the base directory: the runner fetches the requested ref into its clone, detaches `HEAD` and resets hard, which is near-instant when little has changed. Above 1, the runner fetches into that clone and checks out a separate worktree for every session.

If either value differs between the two runners, the resumed session has a different working directory. Absolute paths that the agent recorded earlier in edits, tool calls or its own notes then refer to a location that no longer exists. For this reason every runner in an environment should get identical values, never a per-host value such as an instance ID or hostname, and both flags should be written out so that neither relies on a default:

```
--base-dir /workspace --capacity 1
```

The shared path also has to be writable everywhere. Before registering, a runner creates the base directory and checks that it can write there, and otherwise exits with `cannot create or write to base directory`. A runner started as root creates the default `/workspace` on its own. For a non-root runner, create the directory in advance and make the runner's user its owner, or choose a directory that the user already owns.